An intern at an aquarium-supplies shop starts generating a made-up API key for a demo server that only says hello, because a card in the Claude Console looks like it is waiting for a login.

He can drop that work. He is following the MCP tunnels quickstart for Claude Platform (MCP tunnels are in research preview and connect Claude to a private MCP server). After he clicks **MCP server**, selects the tunnel, and enters **Subdomain** `echo` and **Path** `mcp`, the server's card may show **Connect** or **Needs vault**. The quickstart's sample, `hello_server.py`, requires no authentication, so either label can be ignored.

The reason is specific to that sample server, so the advice covers this quickstart test only. His next actions are to select an environment, click **Create session**, and ask "Use the hello tool to greet tunnel."